Every order taken by a food truck's text-message bot starts with the same short preamble: a greeting style and a six-item menu, about 300 tokens in all. The developer hoped that repeating identical text would earn the cheaper rate for reused input on Claude Opus 5.5, yet the preamble is not being cached.

The feature he wants is prompt caching, and it has a size threshold. On Claude Opus 5.5 the minimum cacheable prompt length is 512 tokens. A 300-token preamble falls short of that, however often it repeats.

If the truck later adds catering options and topping descriptions so that the prompt reaches 512 tokens or more, it becomes long enough to cache. On Claude Opus 5.5 a cache read then costs $0.20 per million tokens, against $4 for regular input, and a 5-minute cache write costs $5 per million tokens.